**Getting a 400 when adding a service account to an old workspace. The JSON looks fine. Ideas?**

Check whether the workspace is archived. The Claude API's beta Create Service Account Workspace Member endpoint, `POST /v1/organizations/workspaces/{workspace_id}/service_accounts`, returns HTTP 400 when the workspace in the path has been archived, even with a correct body.

Look at the other side of the request too. An archived service account cannot be added to a workspace, and the endpoint rejects the attempt. So both IDs need to point at things that are not archived: the workspace given as `workspace_id` and the account given as `service_account_id`. Separately, the endpoint only works with an `org:admin`-scoped OAuth access token and not with an Admin API key.